An operations lead at an architecture practice has two questions about the team's AI spending. The first is which people account for it. The second is how the overall amount has moved from one period to the next.

The Claude Enterprise Analytics API answers these with two different pairs of endpoints, announced in public beta on May 7, 2026. For the first question, `user_usage_report` and `user_cost_report` show tokens and cost by user. For the second, `usage_report` and `cost_report` show totals over time. Cost is given in US dollars.

To see who spent what, she pulls the two reports whose names begin with `user_`. To follow the trend for the whole practice, she pulls the two without that prefix. The beta is for Claude Enterprise organizations on consumption plans.